**Q: Some entries in my Claude Connector Request Blocks list have an ID but no name or URL. Is that a bug?**

It's expected. Each Connector Request Block returned by the beta Connectors API (Claude Enterprise only) has a `directory_connector` object describing the connector that members can't request in claude.ai. Its fields are `type` (always `directory_connector`), `id`, `name`, `description`, `directory_url` and `url`.

When the connector directory does not show the listing to your organization, only `id` is set. Your code should rely on `id` and be ready for `name`, `description`, `directory_url` and `url` to be empty, since each of those four is a string or null.